**What carries across a model handover, and what doesn't**

A refusal can arrive in the middle of a turn, after Claude has already produced text and tool calls. If the request enables Resumable Messages, a beta feature on the Claude API and other platforms (on Amazon Bedrock it isn't available in AWS GovCloud), another model might take over. A `fallback` block in the `assistant` message separates the refusing model's output from the new model's output, and the material ahead of it is treated unevenly.

Text crosses the boundary on one condition: a tool result must come after it. Any other text is unseen by the new model, which starts it again after the `fallback` block. Consider `claude-fable-5-1` drafting a long report and refusing halfway, with no tool result following the draft. Its successor has no view of those pages and begins the report afresh. The application then holds two copies. It should stop displaying the first one while leaving it in `messages`.

Tool calls follow a separate test with two parts. The Claude API skips a call when it has no result and when it sits before a `fallback` block within the same `assistant` message. Being skipped doesn't remove the call from the conversation. Provided that its block is complete, the application returns it as received, like every other complete block, and does not execute it.

One request-level requirement also outlasts the handover. The `resumption-2026-10-08` beta header that accompanied the refused request has to remain on later requests, including those sent after the new model has finished the turn.